The Create a Memory Store endpoint of the Claude API beta on Amazon Bedrock can be called with curl, using AWS SigV4 to sign the request. The command below creates a Managed Agents memory store named "User Preferences". It reads the region, access key ID, secret access key and session token from environment variables.

```bash
curl https://bedrock.$AWS_REGION.amazonaws.com/anthropic/v1/memory_stores \
    -H 'Content-Type: application/json' \
    -H 'anthropic-version: 2026-10-21' \
    -H 'anthropic-beta: managed-agents-2026-04-01' \
    --aws-sigv4 "aws:amz:$AWS_REGION:bedrock" \
    --user "$AWS_ACCESS_KEY_ID:$AWS_SECRET_ACCESS_KEY" \
    -H "x-amz-security-token: $AWS_SESSION_TOKEN" \
    -d '{
          "name": "User Preferences",
          "description": "Per-user preferences and project context."
        }'
```